# Field reference: the `auth` object of a `wag` credential

In Claude Managed Agents, a vault credential of type `wag` lets an agent call an MCP server as itself through workload authorization grants. The feature is in beta on every model, runs through Managed Agents on the Claude API, is available by request, and needs the `managed-agents-2026-04-01` beta header.

```bash
curl --fail-with-body -sS \
  https://api.anthropic.com/v1/vaults/vlt_011CZkZDLs7fYzm1hXNPeRjv/credentials \
  -H "Authorization: Bearer $(ant auth print-credentials --access-token)" \
  -H "anthropic-version: 2026-10-21" \
  -H "anthropic-beta: managed-agents-2026-04-01" \
  -H "content-type: application/json" \
  -d '{
    "display_name": "Tickets",
    "auth": {
      "type": "wag",
      "mcp_server_url": "https://mcp.example.com/mcp",
      "scope": "tickets:read",
      "aud_tenant": "acme-prod"
    }
  }'
```

**`mcp_server_url`.** The URL can be up to 2,047 characters long. It must use the default port and a public ASCII hostname without a trailing dot, and it can't embed a username or password. An MCP tunnel isn't a valid target.

**`scope` (optional).** This holds space-separated OAuth scope values, no more than 16 of them and 512 characters in total. Scopes that Anthropic reserves are excluded.

**`aud_tenant` (optional).** The value is printable ASCII without spaces, 256 characters at most. Java and PHP call it `audTenant`; C# and Go call it `AudTenant`. The name abbreviates "audience tenant": the audience is the authorization server that receives the grant, and the tenant is your account there. Since one issuer URL covers all of your accounts, this value lets the server issue the token for the right one.

**Mutability.** Everything inside `auth` is fixed at creation, whereas `display_name` and `metadata` accept updates. Changing an `auth` field means noting the present values, archiving or deleting the credential, and creating another. Take the notes beforehand, because archiving leaves `scope`, `aud_tenant`, and `issuer` without values.